The fallback credit token is bound to your caller identity on Claude Models on Google Cloud (Google managed), Amazon Bedrock, and Amazon Bedrock (bedrock-runtime), where there are no workspaces. This token is what a refusal returns under fallback credit, a Messages API beta. Sending it as `fallback_credit_token` on a retry to another Claude model reduces the cost of that retry.